**I figured a single classification prompt scales to any number of categories. Is there a point where I should change the design?**

Yes, around 20 or more intent categories. An intent is the label for what a support ticket asks for. As the number of classes grows, so does the number of examples required, and a single prompt sent to the Claude API can become unwieldy. The alternative to consider is a hierarchical classification system that uses a mixture of classifiers. A top-level classifier picks a broad category, and a sub-classifier for that category refines the choice. Running multiple classifiers can increase latency, so Anthropic recommends the fastest model, Haiku, for this design; in Python code, that could be `DEFAULT_MODEL = "claude-haiku-5-5"`.